**I attested a manual control in claude.ai's Security Center today and figured I was finished for good. A teammate says it comes back in three months. Who's right?**

That depends on how you saved it. On the Security posture page (headed Security Center), saving an attestation, your recorded statement about a control, gives it an end date 90 days after the save. The exception is a choice made by the person saving: an attestation saved without an end date has none.

If you didn't pick that option, your teammate is right. Once the end date arrives the attestation is no longer in effect, and a manual control with no attestation in effect shows `not_attested`. An attestation with no end date can still end in other ways, such as someone clearing or changing it.